The `audit-xls` skill belongs to the earnings-reviewer agent plugin in Anthropic's GitHub repository anthropics/financial-services. It audits a spreadsheet for formula accuracy, errors and common mistakes. Its description lists the phrases that trigger it: "audit this sheet", "check my formulas", "find formula errors", "QA this spreadsheet", "sanity check this", "debug model", "model check", "model won't balance", "something's off in my model" and "model review".